**Does splitting a contract for Claude require a tokenizer?**

*Before chunking a 300,000-character sublease, do I have to count tokens? How many pieces should I expect?*

Anthropic's Python example of meta-summarization (summarizing chunks separately, then merging the results) needs no token count for this step. Its helper uses plain string slicing, so the unit is characters:

```python
def chunk_text(text, chunk_size=20000):
    return [text[i : i + chunk_size] for i in range(0, len(text), chunk_size)]
```

The default `chunk_size` is 20000 characters. The range steps through the string by that amount, and each slice starts where the previous one ended. A 300,000-character agreement therefore yields 15 chunks, and each one goes to Claude for its own summary. To get larger or smaller pieces, pass a different `chunk_size`, remembering that the number means characters and not tokens.